**How do I cache my tool definitions in the Claude API?**

Add `"cache_control": {"type": "ephemeral"}` to the last tool in your `tools` array. It is a sibling of `name`, `description` and `input_schema`. That marker is a cache breakpoint, and prompt caching stores the whole tool-definitions prefix, from the first tool through the marked one. A single marker therefore covers both tools in this request fragment:

```json
{
  "tools": [
    {
      "name": "get_weather",
      "description": "Get the current weather in a given location",
      "input_schema": {
        "type": "object",
        "properties": {
          "location": { "type": "string" }
        },
        "required": ["location"]
      }
    },
    {
      "name": "get_time",
      "description": "Get the current time in a given time zone",
      "input_schema": {
        "type": "object",
        "properties": {
          "timezone": { "type": "string" }
        },
        "required": ["timezone"]
      },
      "cache_control": { "type": "ephemeral" }
    }
  ]
}
```

Here `get_weather` needs no marker of its own.